**Analytics, work assistants and office tools using Claude**

The 3-day workweek is the declared vision of an all-in-one AI workspace offering AI Slides, AI Sheets and AI Docs, which appears in claude.com's Powered by Claude directory as Genspark. Automating workflows across business functions with AI assistants for work is the aim of another entry, Dust. For big data and machine learning on a unified analytics platform, the same curated list of businesses that use Claude includes Databricks.